Whether cost per task can go up, how much quality can drop, which latency metric matters most, and which requests count (p50, p90 or p99) are the restrictions that shape Claude API latency work. `/claude-api latency-optimize` asks about them once, after showing what it first found, with at most four multiple-choice questions whose first option carries the label "(Default)". A user who asked a question gets the full answer first and is asked only on wanting something measured or changed. All of the questions go in a single `AskUserQuestion` call.